"AI Fluency for pK–12 educators" on Claude Academy treats the foundational AI Fluency concepts only lightly. Participants who want a deeper understanding may wish to complete two other courses before they begin: "AI Fluency: Framework & Foundations" and "AI Capabilities and Limitations." Taking them first is a suggestion for those seeking more depth ahead of the educator-focused curriculum.